**Q: Were MCP tasks designed as a replacement for tool calls, or as a special kind of tool?**

Neither. In SEP-1686, the Model Context Protocol (MCP) proposal created on 2025-10-20, the task primitive is designed to augment other requests. A tool call is one example of a request it can augment, but the goal was wider: enabling "call-now, fetch-later" execution across all requests. The client issues a request, then uses the associated task ID to query the state and results afterward.

One condition applies: the pattern is available only with servers that support the task primitive. SEP-1686 describes the experimental feature in the `2025-11-25` specification, and the current MCP specification holds the authoritative requirements.